Choosing where to access Claude decides whether the SDK can run a developer's tools for an agent session's custom tool calls. That pairing is listed for Claude Platform on AWS and for the Claude API, and for no other platform. Microsoft Foundry, the two Amazon Bedrock options and the Anthropic managed and Google managed Google Cloud offerings show only Messages API support. The two-platform capability is the tool runner's support for Managed Agents, a beta feature that covers every model.